An operations director has had Claude helping with the month-end close and faces two decisions. One is whether the process is ready to advance. The other is whether a new model can replace the one in use. Her team has opinions on both, and she wants evidence. In Anthropic's guide "The AI investment firm," evals answer both questions: they show when a process is ready for the next stage, and they show when a new model can take over. An eval here is a test set built from the team's real work. The guide's last getting-started step applies the same idea: "Move up a stage when the evals say so," and then pick the next process. The director therefore bases both decisions on the eval results.